Following a merger, a commercial laundry group has two Claude deployments. One division uses Claude Platform on AWS, and the other runs Claude Managed Agents on Amazon Bedrock. An infrastructure engineer hopes to describe both in code and assumes that, since both involve AWS, one template will fit.

The Claude Platform Terraform provider (Terraform Registry source address `anthropics/anthropic`) reaches both, but its December 3, 2026 beta gave them different coverage. On Claude Platform on AWS, as on Claude Models on Google Cloud (Anthropic managed), it could manage many of its resources. The provider's full set spans organization resources such as workspaces and Claude Managed Agents resources such as vaults. On Claude Managed Agents on Amazon Bedrock, it could manage agents, memory stores, and memories.

The engineer therefore plans the Bedrock configuration around those three resource types.